**Pull request thread: the blank status bar on Claude Sonnet 5.6**

A coding assistant streamed thinking summaries into a status bar on Claude Sonnet 5.5. After the move to `claude-sonnet-5-6`, the bar stayed empty while the model reasoned. The first fix proposed was to turn thinking off.

**Reviewer:** That won't work on this model. Claude Sonnet 5.6 shipped on December 21, 2026 with thinking always on, and code that turns it off can break.

**Author:** Why is the bar empty, then?

**Reviewer:** On Claude Sonnet 5.6, and on Claude Opus 5.6 as well, thinking summaries arrive after the reasoning ends. Our bar displayed them live, so it needs another progress indicator.

**Author:** A spinner?

**Reviewer:** A spinner would do, but thinking titles say more. They launched in beta on the same date for Claude 4 and later models. They are short status lines that tell users what Claude is working on while it thinks. These are the relevant request fields:

```json
{
  "model": "claude-sonnet-5-6",
  "thinking": { "display": "titles" }
}
```

**Author:** Is that field enough?

**Reviewer:** No. Setting `thinking.display` to `"titles"` has to happen on a streaming request, and the request must send the `thinking-display-titles-2026-12-01` beta header.

**Author:** Our details panel also shows the summary once the answer is done.

**Reviewer:** Titles come in place of the thinking summary. If we request titles, plan the panel without a summary. If the panel matters more, keep summaries and use the spinner during reasoning.